The Foundation tier, the minimum viable security level in Anthropic's guide "Zero Trust for AI Agents," has had its floor raised. The guide gives the reason as AI-accelerated offense, which has compressed exploitation timelines. As a consequence, it states that "friction-only controls no longer qualify" as Foundation-level security for smaller deployments or initial implementations of AI agents.